A 300% increase in new features shipped to production and 4x faster feature deployment are the two numbers at the top of Anthropic's case study on Gumroad, the e-commerce platform for digital creators. A third result comes without a figure: engineers had to switch context significantly less often to answer customer support tickets. Anthropic's Claude Platform case study attributes these outcomes to Gumroad's adoption of Claude, for which the company picked Claude 3.5 Sonnet.